The recommended `max_tokens` headroom on Claude Sonnet 5.6 comes in two sizes, both measured at `low` effort for Messages API code that used to run without thinking. Coding, agent and document workloads add about 16,000 tokens. Classifiers add about 1,024, and chat and support applications add about 1,024 as well. The extra space covers thinking, which consumes output tokens. One ceiling applies after the addition: when the resulting limit is greater than 21,333, the SDK requires the response to be streamed.